At month end, a bookkeeper for a small fitness app needs bills pulled in different ways: one specific bill, every bill for a given client, and every bill tied to one recurring plan a client holds. The Chargebee plugin for Claude, which connects Claude to live Chargebee invoice data, lists four invoice lookup tools:

```
invoice_lookup-retrieve_invoice_tool
invoice_lookup-list_invoices_by_customer_tool
invoice_lookup-list_invoices_tool
invoice_lookup-list_invoices_by_subscription_tool
```

The names map onto her three needs. One tool is named for retrieving an invoice, another for listing invoices by customer and another for listing invoices by subscription. The remaining one, `invoice_lookup-list_invoices_tool`, is named simply for listing invoices. These four make up the full `invoice_lookup` group among the plugin's 24 listed tools.